**Q: Two Claude Code mods, same event. Who goes first?**

Load order decides it. When several mods (TypeScript functions that hook into the events Claude Code emits) attach to the same event, they run in the order they load. The first mod to load sees the event first and sees the result last. Suppose mod A loads before mod B and both hook a tool call: A gets the event before B does, and A gets the result after B does. Anthropic says this ordering is what lets you stack mods written by different authors.